Fatima is evaluating an experimental deployment and doesn't know how much conversation it can hold. Claude Code doesn't recognize the model ID, so it compacts to fit a guessed context window. She would prefer to let the conversation grow until the server itself refuses it.

One environment variable gives her that behavior for unrecognized IDs:

```bash
export CLAUDE_CODE_DISABLE_UNKNOWN_MODEL_WINDOW_ENFORCEMENT=1
```

Claude Code then waits to compact until the API rejects the conversation with a too-long error it recognizes. This recovery depends on the error's wording. If Fatima's LLM gateway rewrites the message into text Claude Code doesn't recognize, the recovery never runs, so she should check what her gateway does to such errors before relying on this setting.